**Q: Our AI pilots went well. What does Anthropic say it takes to go from a few pilots to the whole company?**

A: Anthropic's Enterprise AI Transformation Guide covers this in Step 3, "Scale impact" (Chapter 04). It names three requirements for moving from successful pilots to enterprise-wide transformation. The first is structured training programs. The second is dedicated centers of excellence, meaning specialized teams whose job is to sustain and expand AI capabilities. The third is governance that scales with adoption. The same chapter also argues that pilot wins mean nothing if they stay isolated, so it advises systematically measuring impact and broadcasting the results to inspire broader adoption.